**Q: Where in a Bedrock Managed Agents session can I see the S3 location that's attached to it?**

Look in the `resources` array. The example session returned by the beta Amazon Bedrock Archive Session endpoint lists one entry there, of type `s3_mount`:

```json
{
  "id": "sesrsc_011CZkZB2nPq8yVxKdE4wQ1b",
  "created_at": "2026-03-15T10:00:00Z",
  "description": "The finished claim report",
  "instructions": null,
  "is_output": true,
  "mount_as": "read_write",
  "mount_path": "/mnt/outputs",
  "region": "us-east-1",
  "s3_uri": "s3://acme-agents/outputs/sesn_011CZkZAtmR3yMPDzynEDxu7/",
  "type": "s3_mount",
  "updated_at": "2026-03-15T10:00:00Z"
}
```

The S3 location is in `s3_uri`, accompanied by `region`. In this sample, `mount_path` is `/mnt/outputs`, `mount_as` is `read_write` and `is_output` is `true`. The entry also has its own `id`, a `description`, an `instructions` field that is `null` here, and the `created_at` and `updated_at` timestamps.